Two models, Claude Fable 5 and Claude Mythos 5, have their safety evaluations and deployment decisions recorded in one place. A reader researching how Claude Fable 5 was assessed for safety therefore opens the same write-up as a reader researching Claude Mythos 5, the separately offered model for defensive cybersecurity that only verified organizations can access. That shared document is the Claude Fable 5 and Claude Mythos 5 system card, hosted on Anthropic's website at https://www.anthropic.com/claude-fable-5-mythos-5-system-card.